**`Workspace not trusted` when dispatching a Claude Code background session**

```text
Workspace not trusted. Run `claude` in /path/to/project once and accept the trust prompt, then retry.
```

Claude Code prints this when you start or restart a background session in a directory you haven't trusted and the workspace trust dialog, which asks you to trust the directory, couldn't appear. The session is not started. To fix it, run `claude` in the directory the message names, accept the trust dialog, and then run your original command again.